**The most flexible grading approach and its cost**

Evaluating a response against absolutely any criterion is possible when people read and score the outputs of a prompt themselves. The price of that freedom is a process that takes a lot of time and is tedious to carry out. This trade-off belongs to human graders, which Claude Academy's course on Claude with Google Cloud's Vertex AI ranks as more flexible than either code graders (custom programmatic checks) or model graders (another AI model assessing quality).